Claude Platform on AWS is covered by a linked AWS account, which is an AWS account that you've proved to Anthropic you administer. The same kind of link covers Amazon Bedrock. Timing matters: when Claude Platform on AWS is set up after the account was linked, a refresh verifies the account again and links its new Claude Platform organization to yours. You can't reverse that link yourself, so check for reasons to wait first. The **Refresh** button appears when you open the account on the Verification Portal's **Linked accounts** page, and only accounts linked with the standard "Link a cloud account" steps have it.